Priya builds a small interactive expense summary that appears inside Claude conversations. She has been eyeballing screenshots of Claude to guess how round the corners are, how thin the lines look and how soft the shadows fall, and her panel still looks like a stranger pasted into the chat.

Her panel is an MCP App, an interactive interface that appears within Claude's conversational flow, and she doesn't need to guess. The host client automatically gives MCP Apps a set of style variables as CSS custom properties. Alongside color and typography tokens, the set includes radius tokens, a border width token and shadow tokens. Referencing them makes the interface feel native to Claude:

```css
.card {
  border-width: var(--border-width-regular);
  border-radius: var(--border-radius-md);
}
```

Priya deletes her hand-measured pixel values and points each rule at the matching token.